A backend engineer at a software company is adding video help calls to a customer app. Customers book a time slot with a technician, and he needs to decide how each call gets its access credential and how the camera and microphone are handled. The Video SDK Flutter guide in the Zoom plugin (`partner-built/zoom-plugin` in Anthropic's knowledge-work-plugins GitHub repository) covers this as the "telehealth or support session app" scenario. It sets out two points. First, the session token is issued by the backend, per appointment, so his server produces a token for each booked call. Second, the app controls audio and video with strict permission and consent flows. The work therefore divides between his backend, which issues tokens, and the Flutter app, which manages audio, video and the permission and consent steps.